Help-desk tickets pile up for Rosa, an IT administrator at a dental group on Claude Enterprise. Since the HIPAA configuration was applied, developers say Claude Code refuses `--cloud`, `/teleport`, and Remote Control.

The refusals are expected while cloud sessions and Remote Control are off. Whether they can be lifted depends on the configuration: an Owner can turn both on once the unified HIPAA configuration is applied, while under the earlier HIPAA configuration they aren't available.

Rosa has an Owner open **Organization settings > Data and privacy**. A **Unified HIPAA configuration** row with a check mark and no button means that it's applied. At least 1 hour after it was applied, the Owner can go to **Organization settings > Claude Code**, turn on **Cloud sessions**, and then **Remote Control**, which needs cloud sessions on.